# Worked Example: Verifying That a Slash Command's Guardrails Hold

Two tests in the testing-strategies reference of the command-development skill (plugin-dev plugin, anthropics/claude-plugins-official) check that a control around a Claude Code slash command is working. One targets the `allowed-tools` frontmatter field, and the other targets a hook.

**Test A: a disallowed shell command.** This belongs to Level 6, Bash Execution Testing. That level verifies that commands written with the inline `` !` `` syntax execute correctly, that their output is included in the prompt, that failures are handled, and, as a security matter, that only allowed commands run. For the security item, the tester writes a sample command with a deliberate mismatch: the frontmatter allows only `echo`, but the body calls `ls`.

```bash
cat > .claude/commands/test-forbidden.md << 'EOF'
---
description: Test forbidden command
allowed-tools: Bash(echo:*)
---

Trying forbidden: !`ls -la /`
EOF

> /test-forbidden
# Verify: Permission denied or appropriate error
```

Here an error is the passing result. The call should fail or be blocked, and the tester looks for a permission-denied message or another appropriate error.

**Test B: a hook that validates an operation.** This is the Command + Hook integration scenario. The setup pairs a command, `.claude/commands/risky-operation.md`, with a PreToolUse hook whose job is to validate the operation.

```bash
> /risky-operation
# Verify: Hook executes and validates before command completes
```

Order matters in this test. The tester confirms both that the hook executes and that its validation takes place before the command completes.